User activity analytics for an organization come from `GET /v1/organizations/analytics/users`, and the Anthropic Rust SDK delivers them as `Page<BetaAnalyticsUserActivity>`. The beta call is `list(UserListParams)` on `client.beta().organization().analytics().users()`. The `analytics()` step in the chain matters: `client.beta().organization().users().list(UserListParams)` calls `GET /v1/organizations/users` and returns `Page<BetaOrganizationUser>`.

```rust
// user_params: UserListParams
client
    .beta()
    .organization()
    .analytics()
    .users()
    .list(user_params)
    .await
```